Sales managers at a toy distributor type requests like "Analyze sales data and create a presentation" into an internal assistant. The developer plans a router that splits such a sentence into parts and sends one request for each ability involved.

That router is unnecessary with Agent Skills on the Claude API. Skills are folders of instructions, scripts and resources that extend Claude, and several can be combined in a single `client.messages.create` call to handle a complex workflow. Here the pre-built `xlsx` (Excel) and `pptx` (PowerPoint) Skills join the distributor's custom Skill, with the required code execution tool enabled, in the Python SDK:

```python
skills = [
    {"type": "anthropic", "skill_id": "xlsx", "version": "latest"},
    {"type": "anthropic", "skill_id": "pptx", "version": "latest"},
    {"type": "custom", "skill_id": "skill_01AbCdEfGhIjKlMnOpQrStUv", "version": "latest"},
]

response = anthropic.Anthropic().messages.create(
    model="claude-opus-5-6",
    max_tokens=4096,
    container={"skills": skills},
    messages=[
        {"role": "user", "content": "Analyze sales data and create a presentation"}
    ],
    tools=[{"type": "code_execution_20250825", "name": "code_execution"}],
)
```